An agency that builds chat assistants for retail brands keeps one Claude workspace per project, and there are now dozens. The operations engineer wants their safety data in an Amazon S3 bucket that the agency owns, and repeating the same clicks for every workspace is not appealing.

The Admin API suits this case. Customer-owned storage, a feature of Enterprise Frontier Safeguards (EFS, in beta), keeps a workspace's Sealed Safety Data in the customer's bucket, and the Admin API can register, check, and attach an Amazon S3 bucket for it. That makes it useful for scripting the setup or managing many workspaces.

One part stays outside the script. The API handles most steps, but the setup file still has to come from the Claude Console, where an Organization Admin gets it. The engineer should schedule that Console visit alongside the scripted work.